Some tests can't survive a language migration because they rely on functions, private state or language features that the target language version won't have. The Claude Code Migration Kit calls these internal-bound and leaves them out of the judge, its old-versus-new comparison harness, while recording what behavior each was guarding. Tests that both implementations can answer as an external call are labeled portable. Claude makes this split for every test after checking the feasibility report's call #3 census against the code, and backs the two counts with a grep/file receipt. This is the categorize step of `prompts/00b-judge-setup.md`.